Slides for a recruiting-software company's roadmap promise a big quality jump from letting its Claude agent phone a smarter model. The engineer reviewing them looks for evidence.

That design is the advisor strategy: an executor model runs the loop and consults an advisor model on demand. Anthropic compared three pairings with the executor alone at the same effort, and the gain was small or absent:

- Internal agentic-coding benchmark, Claude Opus 5.5 at `high` with a Claude Fable 5.1 advisor: 1.7 points higher, at the edge of run-to-run noise.
- GPQA Diamond, Claude Haiku 5.5 or Claude Sonnet 5.5 at default effort with a Claude Opus 5.5 advisor: within noise.
- Chartography, Claude Opus 5.5 at `low` with a Claude Fable 5.1 advisor: 7 points lower, beyond noise.

Only the coding executor consulted often. The advisor tool is in beta, and the slides need measurements from the company's own tasks.